**Why is it called Lovable? Kind of an unusual name for a software-building tool.**

The name comes from a belief held by Lovable's CEO and co-founder, Anton Osika. "Fundamentally, I think software should be about human emotions and the way to create products that really delight," he said in Anthropic's case study on the company. He also spoke there about trust, which the case study describes as the harder and more durable goal for him. Osika called a trusted brand that people love and keep coming back to "very, very rare in AI," and added that having one is "not something that you magically achieve."